A contractor hired by a craft-brewery tour company is asked to let customers log in with their Claude accounts. The company offers two kinds of access: an invitation to its claude.ai organization and credentials for the cloud platform through which it calls Claude.

Neither is the right home for the work. An OAuth app for signing in with Claude (a Beta Service) is created in a Claude Console organization, and a claude.ai organization can't hold one. The Console organization must be on the first-party Claude API, `api.anthropic.com`.

Since the company reaches Claude only through a cloud platform, it has to create a separate organization on the Claude API for this app. Whoever creates the app needs the Admin role in that organization, so either the contractor gets that role or an existing admin does the registration.